**Porting Anthropic's Python insurance chatbot for Claude to my own product. Should each demo conversation become a user/assistant pair in the messages I send?**

No. In Anthropic's Acme Insurance example the demo conversations are never separate API messages. They are plain text inside a single triple-quoted Python string called `EXAMPLES`. Every sample opens with a numbered tag, gives the customer's line after `H:`, gives the assistant's reply after `A:`, and closes with the matching tag. The pattern repeats from `<example 1>` through `<example 5>`. Here is the shape, shortened to one sample:

```python
EXAMPLES = """
Here are a few examples of how you can interact with customers:

<example 2>
H: Hi, what are your business hours?

A: Our business hours are Monday to Friday, 9 AM to 5 PM EST.
If you have any questions or need assistance, feel free to reach out during those times.
How else can I assist you today?
</example 2>
"""
```

That string is later joined with the other prompt parts into one block of text.